Before each Claude Code session begins on her build hosts, Mei's shell script has to decide what to set up. She was about to install a JWT library on every host just to read the session's credential.

She doesn't need one. In a Claude Code self-hosted environment (public beta on Team and Enterprise plans), wrapper scripts run inside the session before Claude starts, and they can call the runner binary's built-in decoder:

```bash
"$CLAUDE_RUNNER_CLAUDE_BIN" self-hosted-runner decode-token
```

`CLAUDE_RUNNER_CLAUDE_BIN` holds the path to the runner's binary. The subcommand strips the token's prefix, verifies the signature against Anthropic's JWKS endpoint of published keys, checks expiry, and prints the claims as JSON.

Signature and expiry are its only checks. It doesn't examine `iss`, `aud` or `ccr:role`. If Mei's auth decision depends on those claims, her wrapper must read them from the printed JSON and compare them explicitly.